A price-comparison tool might want fresh figures from the web, returned as JSON that matches a fixed schema. On Claude Opus 5.6 and Claude Sonnet 5.6 the Claude API permits this, with one loss: no citations come attached to the JSON. An interface that expects them will find none in the structured result. That is the trade-off of pairing the web search tool with structured outputs on these two models.